**Q: My Claude Code mod asks for a confirmation in the band above the prompt. If the user collapsed the band, I figured I'd reopen it from code, or `/clear` would reset it. Will that work?**

Neither will. Once a terminal user collapses the band, it stays collapsed until that user expands it, and `/clear` doesn't change that. It is expanded again the next time Claude Code starts. Your mod has no way to expand it.

While collapsed, the band hides everything mods draw there and nothing presses its buttons, so your confirmation could sit unseen for the rest of the session. Don't make the band the only place your mod shows something the user has to answer; show it somewhere else too.